`state.expenses`, `state.income`, `state.categories` and `state.monthlyTotals` are the parts of the dashboard state that the Finance Email Tracker updates. This TypeScript listener is an example in the UI State and Components Specification of the email-agent demo (anthropics/claude-agent-sdk-demos). An expense joins `expenses` and raises its category's `total` and `count`. Income joins `income` and leaves category totals alone. Each item stores `email.messageId` as its `source`. Monthly entries use the first seven characters of the date as the key, and `net` is recalculated.

```typescript
const month = classification.date.substring(0, 7);
state.monthlyTotals[month].net =
  state.monthlyTotals[month].income - state.monthlyTotals[month].expenses;
```